**What do I need before trying the context compaction cookbook? I'm on Python 3.10 with an older `anthropic` package.**

Both need an upgrade. The Claude Cookbook's November 24, 2025 recipe on SDK-based automatic context compaction, which compresses conversation history when token usage passes a threshold, lists three required tools: Python 3.11 or higher, an Anthropic API key, and Anthropic SDK version 0.74.1 or later. Python 3.10 falls below that minimum. The recipe's install command updates the Python SDK package:

```python
%pip install -qU anthropic python-dotenv
```

On the knowledge side, the recipe assumes a basic understanding of agentic patterns and tool calling, because its example is a customer service agent that works through support tickets by calling tools.